**Are the SDK conveniences all stable on Anthropic-managed Claude on Google Cloud? I lean on the tool runner a lot.**

Many of them are beta, the tool runner included. On Claude Models on Google Cloud (Anthropic managed), these SDK-side features carry the beta label:

* Tool runner
* Tool runner compaction helper
* Memory tool helpers
* Client-side MCP helpers
* Client-side fallback
* Browser and computer use SDK toolsets

Three SDK-side features have no beta label: SDK middleware, SDK tracing and typed structured output helpers. A helper's label can differ from that of the feature it sits under. The memory tool isn't marked beta on this offering, but its helpers are, and the same split applies to the computer use and browser use tools versus their SDK toolsets.